Herogen, Delivery Hero's autonomous software delivery agent, shipped as an MVP (minimum viable product) in Q4 2025 with a single merged pull request. Rodrigue Schäfer, Vice President of Platform, said the goal for Q1 2026 was 100 merged pull requests and that it was met before Herogen went GA (general availability) in February. He continued: "Then we set 500, met that, doubled to 1,000, met that. We ended the quarter at 18 times the original goal."